**Q: Is there a way to ask Claude about causes of death and disease in different countries using IHME's data?**

Yes. IHME GBD is a connector listed in the Claude marketplace at claude.com/marketplace/plugins/ihme-gbd. It lets you put questions to Claude about the Global Burden of Disease (GBD) study run by the Institute for Health Metrics and Evaluation (IHME). The listing summarizes its subject matter as causes of death, disease burden and risk factors worldwide. You are not limited to a fixed set of places or conditions: according to the listing, questions can concern any country, region, cause or risk factor. The marketplace page carries an "Add to Claude" link for the connector.